**From an empty Rust project to an Amazon Bedrock client for Claude**

Getting a Rust program onto Amazon Bedrock starts at the command line, where `cargo add anthropic --features bedrock` adds the SDK with Bedrock support. The next decision depends on the model. A model that is offered only on `bedrock-runtime`, such as Claude Opus 5.6, calls for `anthropic::platforms::bedrock`. The example below uses the other module, `bedrock_mantle`, with the region set to `us-east-1`, and should not be used for those models:

```rust
let client = anthropic::platforms::bedrock_mantle::ClientBuilder::from_env()
    .region("us-east-1")
    .build()?;
```